A developer at a hotel group, Kwame, looks after a live virtual concierge built with Runway. The breakfast hours have changed, a spa guide must be added, and a test character should be removed. He asks which of these his coding agent can do.

The Runway Dev plugin in the Claude marketplace manages live-avatar resources in a Runway Dev account. Four tools act on avatars:

```
get_avatar
list_avatars
update_avatar
delete_avatar
```

Five more act on avatar knowledge documents:

```
create_avatar_knowledge_document
get_avatar_knowledge_document
list_avatar_knowledge_documents
update_avatar_knowledge_document
delete_avatar_knowledge_document
```

If the hotel's details are kept in knowledge documents, the tool names line up with his tasks: `update_avatar_knowledge_document` for the hours, `create_avatar_knowledge_document` for the spa guide, and `delete_avatar` for the test character. The listed tools include a create operation for knowledge documents and none for avatars themselves.